`anthropic_beta_telemetry_destination`, a data source in the Anthropic Terraform provider, returns ten read-only attributes describing an OpenTelemetry destination: `created_at`, `delivery_health`, `display_name`, `endpoint_url`, `header_names`, `id`, `state`, `traces`, `updated_at` and `workspaces`. Of these, `display_name` is the human-readable name and is null when none was set. Four of them, `delivery_health`, `state`, `traces` and `workspaces`, are nested attributes with their own schemas.

```hcl
data "anthropic_beta_telemetry_destination" "example" {
  destination_id = "tdst_..."
}

output "display_name" {
  value = data.anthropic_beta_telemetry_destination.example.display_name
}
```